While tidying a Python support-desk bot, an engineer emptied a list of beta names that she believed was unused. Since then, declined requests come back with no credit token.

The list was the `betas` option of the beta refusal fallback middleware, which retries refused requests on other Claude models. Whatever it holds is added to every request that the middleware handles. Its default is `fallback-credit-2026-07-01`. An empty list sends no betas, and refusals then carry no credit token. Dropping her override restores the default.

The token matters for streaming as well: in Python, a refusal with no token that arrives partway through a stream is returned to the caller and isn't retried.

The option exists in the Python, TypeScript, C#, Java, and Ruby SDKs. Go and PHP lack it and always send `fallback-credit-2026-07-01`.